**Briefing: buying signals in the lead-finder skill**

In the lead-finder skill of Anthropic's Small Business plugin, a signal is evidence that something is happening at a prospective customer right now. It makes up 40% of a lead's score and is rated from 0 to 10. The skill's scoring guide calls it the difference between a prospect list and a directory.

**Top of the scale.** A new location, an expansion or a major permit filing rates 10, because the company is spending and its existing vendors may not scale. Hiring for a role related to what the owner sells rates 9, since the budget is already approved.

**Three triggers at 8.** A change of leadership or ownership counts because new decision-makers re-evaluate vendors. Funding, an acquisition or a major contract win brings money and new needs at once. Recent poor reviews of the company's current provider show active dissatisfaction, which the guide describes as "usually the warmest signal available."

**Weaker evidence.** Seasonal timing that matches the company's buying cycle rates 6: the time is right, but there is no specific trigger. A recent website or brand refresh rates 5, as it shows investment but is weak evidence of need. When nothing is found the rating is 2, which marks the lead as cold without disqualifying it.

**Standard of proof.** Every signal needs a date and a source. The guide treats the bare word "Expanding" as a rumor, whereas "Filed a permit for a second location on Mar 14, county records" is a reason to call this week. Claude is told never to invent a signal, on the grounds that fabricated triggers destroy the owner's credibility on the first call and end the owner's trust in the skill.